**Q: Honestly, a confirmation dialog defeats the purpose of "one-click." Why did MCP make it mandatory?**

The friction was a deliberate trade. SEP-1024, a Model Context Protocol (MCP) proposal created on 2025-07-22, describes mandatory consent dialogs as a way to balance security with usability. It acknowledges that the dialog adds a step to configuring an MCP server. In exchange, the dialog prevents potential breaches caused by silent command execution, where a client runs commands embedded in a local server configuration without the user's review or consent. The dialog doesn't remove all risk: users can still approve a malicious command despite the warning, and advanced attackers may craft commands that look legitimate.